A spreadsheet-auditing product saves its agent with `effort` set to `max`. To trial another model on one workbook, the developer swaps only the model ID for that run and assumes that the rest carries along. He later realizes that his comparison used mismatched settings.

In Claude Managed Agents (beta), a session can override its agent's `model` through the `agent_with_overrides` form. The agent's own `effort` is not carried into that override. A `model` override without `effort` runs at that model's default effort level, so an override to `claude-opus-5-6` alone gets the Claude Opus 5.6 default.

An `effort` inside the override sets the session's level. On session create in Python, he restates it:

```python
agent={
    "type": "agent_with_overrides",
    "id": "agent_abc123",
    "model": {"id": "claude-opus-5-6", "effort": "max"},
}
```